MCP server URLs (MCP is the Model Context Protocol) are recorded in Terraform state by the Anthropic Terraform provider for every agent that Terraform reads. That set includes the agents that `anthropic_beta_agents` lists. A token embedded in one of those URLs would be in state along with it, so the provider's docs say to put tokens in a vault credential instead of the URL.